**Checking the size of a file in the Files API**

To learn how large a generated file is, a developer calls `client.files.retrieve_metadata(file_id)` and reads `size_bytes` from the result. Guessing the shorter name `size` produces the error `'FileMetadata' object has no attribute 'size'`, a pitfall noted in the CLAUDE.md of the Skills cookbook in anthropics/claude-cookbooks. Seven other fields accompany the size: `id`, `filename`, `mime_type`, `created_at`, `type`, `downloadable` and `expires_at`. Together they make up the `FileMetadata` object.